Claude Code on Claude Enterprise with zero data retention (ZDR) enabled can't use Covered Models such as Claude Fable 5 without Anthropic's express authorization. To gain access, an organization can ask its Anthropic account team to change the retention setting or set up a separate sandbox organization, or use Claude Code through a first-party (1P) API organization with standard retention. These options are outside Anthropic's Business Associate Agreement (BAA) and must not receive protected health information (PHI). Staying under the BAA means replacing ZDR with the HIPAA configuration applied to Claude Code (local mode) and Cowork (local mode).